**I've got `claude://` Code links with `folder` and `file` parameters from my desktop setup. Will those carry over if I tap them on my phone?**

Those two parameters won't. `folder` and `file` are desktop-only, and the Claude mobile apps for iOS and Android ignore them. For a new Claude Code session on mobile, the parameters that `claude://code/new` uses are `q` (or its alias `prompt`) for composer text, `mode` for `plan` or `code`, `repo` for a GitHub repository in owner/name format, and `branch`, which requires `repo`. To point a mobile session at a codebase, use `repo` with a repository from your connected GitHub account. Claude Code access is required for these links.